**Decision guide: which geometry path does a quote line take?**

In Claude for Manufacturing, an Anthropic plugin, step 7 of the `rfq-to-quote` skill builds an internal estimating model of the customer's part. What arrived with the line decides the path, and every path stops at Gate 3, where an estimator confirms or corrects the draft estimate.

**Is there a drawing?** The normal case is C2, which builds the model from the drawing. A STEP file that comes with a drawing is also C2, because the drawing is the geometry.

**Is a different part's model on file named as the starting point, alongside the drawing?** That is Path B, which adapts the prior model. A new revision of a part the plant has already made does not qualify and stays C2.

**Are there only written specifications?** Path A runs the same build as C2 with text in place of a drawing. Each dimension and tolerance is `reading_basis: from_text`, and its `source_ref` names the file and the line or paragraph. Any datum the build needs is `inferred` and shown at Gate 3. The estimate carries `origin: built_from_text` and `drawing_revision_priced_to: null`.

**Is there a STEP or other 3D file and no drawing?** Path C1 generates nothing: no sketch, no extrude, no change to the customer's geometry. With Fusion connected, Claude imports the file into a new document, reads it read-only and emits `origin: customer_step`, `cad_backend: fusion`. STEP import through the connector is unverified.

**Is a firm quote needed?** Path A cannot supply one. Its lines are ROM (rough order of magnitude), which the `quote-build` skill labels ROM on the internal sheet and calls a budgetary estimate on the customer document. A yes at Gate 3 or an override changes nothing. Only a drawing does, and it re-runs step 7 as C2.